Months of manual work would have been needed for a frontend migration that came with HubSpot's rebranding in 2025, by the estimate in the case study "HubSpot reclaims time for creativity with Claude." HubSpot's teams accelerated that migration instead of doing it all by hand. The tool they used was Claude Code, which HubSpot's engineering organization uses for development work.